**Q: Hi all, first week with Claude Managed Agents. After a restart my service needs to work out whether the agent finished its turn. What should it look at?**

Find the most recent `session.status_idle` event and read its `stop_reason`. The session's status being `idle` doesn't tell you enough, because a session can be idle while the turn is still unfinished.

When the latest idle event has `stop_reason.type === 'requires_action'`, keep following the stream. Any other stop reason type is treated as a point to stop reading. After a restart you can get past events from the history call, which in the TypeScript SDK is `client.beta.sessions.events.list(session.id)`. Use the newest idle event and ignore earlier ones.